# Troubleshooting: a Claude Code output style isn't behaving as expected

An output style is the set of instructions that shapes Claude's role, tone, and format across a Claude Code session. When the result isn't what you chose, check the case that matches.

**You set the style by editing a settings file.** Compare the letter case. The `outputStyle` field must match the style's name as it is written: `Proactive`, `Concise`, `Explanatory`, or `Learning`. Lowercase input works with the `/output-style` command because that command ignores case, but the field should look like this:

```json
{
  "outputStyle": "Explanatory"
}
```

**Your default is ignored in one project.** An `outputStyle` value in `~/.claude/settings.json` is the default across projects, and a project's own settings files take precedence over it. Look for the field in that project's settings.

**You switched mid-session and nothing changed.** The new style starts with your next message. Before Claude Code v2.1.251, a switch applied only after `/clear` or in a new session, so check your version.

**You edited a custom style file and see the old behavior.** In the terminal, style files are read at startup. Restart Claude Code after creating or changing one during a session. Select it with `/output-style <style>`, or through `/config` under **Output style**.

**A different file with the same style name is being used.** Project styles load from every `.claude/output-styles/` directory between the working directory and the repository root. If two of these nested directories define the same name, the one closest to the working directory is used.